Running tools for Claude without the Go SDK's beta tool runner leaves four jobs to your program: describing the tools, finding out why each response stopped, executing the tools, and returning their output to the model. In the Claude API Go SDK, the description is a `ToolParam`, the reason is read from `StopReason`, and the output travels back in `tool_result` blocks. Together these steps form the manual loop.